An airline's team that drafts in-flight magazine copy switches to a different Claude model and is turned away with a 400 `invalid_request_error`:

```text
In order to access this model, your organization or workspace must have data retention enabled.
```

The model requires 30-day data retention, and the company's legacy zero data retention (Legacy ZDR) arrangement doesn't cover it. The team would like to keep zero data retention instead of calling the model from a workspace with 30-day retention enabled.

Enterprise Frontier Safeguards is one way to do that on the Claude API. It comes with a condition: the organization has to qualify for it, so the developer needs to establish that before planning around it. If the airline doesn't qualify, other ways to keep zero data retention remain. It can use a model that doesn't require retention, such as Claude Opus 5.5, or, for Claude Opus 5.6, check whether it can become eligible under Legacy ZDR.